**Vision among Claude Platform's features**

Vision is the feature through which Claude reads and analyzes images that a developer sends to it. Image input is supported by all current models: Claude Fable 5.2, Claude Opus 5.6, Claude Sonnet 5.6 and Claude Haiku 5.5. Vision is one entry in a longer list of Claude Platform features, which also includes streaming, computer use, fast mode, prompt caching, thinking, web search and file handling.